**Reply to a teammate: "I'm an organization developer, so why can't I make a key in the new workspace?"**

Hi Tomás,

Claude Platform has two layers of role, and you have only one of them so far. Your organization role is developer, but each workspace (a division of the organization with its own members, keys and limits) has separate roles. Organization users and developers belong to a workspace only after an admin adds them.

I'll do that now from the Members page in the Claude Console, `platform.claude.com/settings/members`. I click **Add to workspace**, choose the workspace, you and a workspace role, and then click **Add to workspace** again to confirm.

With the Workspace Developer role you can create two types of key in that workspace: personal keys and legacy workspace keys. Workspace Limited Developers and Workspace Admins can create the same two types. The Claude Code workspace is an exception, and its keys are minted for each user at sign-in.

Your workspace role won't decide everything. Whether someone can create a service account key, a key for the default workspace or a key scoped to the whole organization depends on their organization role.

Once you're in, open a page that belongs to a workspace, such as Files at `platform.claude.com/files`. The workspace picker is in the sidebar there, and it moves you between workspaces.

You also asked why Dana from finance has access to an engineering workspace. She holds the organization billing role, which gives her Workspace Billing access everywhere. Organization admins and billing members can't be removed from a workspace while they hold those organization roles.

Best,
Irene